Security posture in the Compliance API connects the Security posture page to the tools a security team already runs. Through Anthropic's Compliance API, whose endpoints live under `/v1/compliance/*`, changes on that page can be brought into your SIEM and other security tools. This fits the broader use that security, legal, and compliance teams make of the API: feeding events into downstream tooling.